`anthropic_access`, an activity type in Access Transparency, is tied to one trigger: a person at Anthropic viewing an organization's covered content, meaning eligible prompts and responses sent through the Claude Messages API or Claude Code sessions. A safety classifier running on that traffic is automated processing and does not write this activity to the Compliance API Activity Feed. If a human reviewer subsequently opens the content, that view is what produces the `anthropic_access` entry.